**Q: I know the file sizes of the pages Claude will load through web fetch. Is there a quick way to convert kilobytes into tokens?**

A: Multiply kilobytes by roughly 250. That ratio comes from typical examples for the Claude API's web fetch tool, which retrieves the full content of webpages and PDF documents:

| Content | Size | Approximate tokens |
| --- | --- | --- |
| Average webpage | 10 kB | 2,500 |
| Large documentation page | 100 kB | 25,000 |
| Research paper PDF | 500 kB | 125,000 |

Treat the figures as estimates for typical content. They matter for budgeting because web fetch has no fee of its own: you pay standard token costs for fetched content that enters the conversation context. One research paper of this size uses about as many tokens as 50 average webpages. The tool's `max_content_tokens` parameter lets you set a limit.